A developer running a price-monitoring agent added a new retailer's host to the container configuration. A job that was already in progress kept failing to reach that retailer, and he suspected the change had not been saved.

This is how updates work in Claude Managed Agents (beta). The configuration lives in an environment, the reusable template for session containers, and it is updated with a `POST` to the environment's own path:

```
POST /v1/environments/{id}
```

Changes apply only to new containers. Existing sessions keep their original config, so the running job still operates under the old `allowed_hosts` list, which controls reachable hosts under `limited` networking. To use the added host, he starts a new session that references the updated environment. He can confirm the saved settings with `GET /v1/environments/{id}`.